A trial outline needs to show which witness or exhibit proves each element of the claim, who authenticates the evidence, and what foundation supports it. An existing civil element chart can be turned into that outline by framing it as an order of proof, without rebuilding the chart. Claude does this when the user says the case is at trial, following the phase-aware framing step of the `/claim-chart` skill in Anthropic's claude-for-legal repository.